**How to check plugins and hooks after updating to Claude Code 2.1.326**

Plugins in Claude Code can bring hooks and MCP servers with them, and version 2.1.326 changed how several of these pieces behave. These steps cover what to look at.

1. **List the enabled plugins.** A plugin that was enabled but refused for a malformed display field in `plugin.json` now loads, together with its hooks and MCP servers. The changelog asked administrators in particular to check what they deploy.

2. **Uninstall unwanted plugins with the new controls.** In `/plugin`, the uninstall, remove and switch questions are now lists. Move with the arrow keys, confirm with Enter, or cancel with Esc. Pressing `y`, `n` or `u` no longer answers them.

3. **Expect bundle files to be deleted.** Uninstalling a plugin also removes the files extracted from its MCP bundles, which use the `.mcpb` and `.dxt` extensions. The files stay if another plugin uses the same bundle.

4. **Review HTTP hook headers.** HTTP hooks ignore `Content-Length` and `Transfer-Encoding` when they appear in the `headers` setting. The length of the request is taken from its body.

5. **Review permission hooks that rewrite commands.** When a permission hook or SDK host changes a command while approving it, the result remains sandboxed if the original was checked as sandboxed. The approver has the option of adding `dangerouslyDisableSandbox: true`.

6. **Check MCP server setups.** `claude mcp serve` no longer honors `sandbox.excludedCommands`.